**Authenticating a connector analytics call from the shell**

Pulling connector usage from a terminal starts with an API key scoped to `read:analytics`, belonging to a Claude Enterprise organization and stored here in `ANTHROPIC_API_KEY`. Send it as a Bearer token in the `Authorization` header, together with `anthropic-version: 2026-10-21`:

```bash
curl https://api.anthropic.com/v1/organizations/analytics/connectors \
    -H 'anthropic-version: 2026-10-21' \
    -H "Authorization: Bearer $ANTHROPIC_API_KEY"
```

This GET request reaches the Claude API's beta Get Connector Usage endpoint, which answers with rows sorted by connector name.